**Decision guide: what are you doing with the knowledge-wiki quickstart?**

The knowledge-wiki quickstart in Anthropic's claude-quickstarts repository (`managed-agents/knowledge-wiki`) centers on one runnable artifact, the notebook `distill_documents_into_knowledge_wiki.ipynb`. Besides the `prompts/` directory and `utilities.py`, every other file in the folder is there to set that notebook up. The folder's CLAUDE.md gives different guidance depending on the task at hand.

**A user asks Claude for a setup walkthrough.** Claude should open `skill.md` in the quickstart's directory and work through it step by step. It should not improvise, because the SDK version matters, the SEC user-agent matters, and so does the fetch order.

**You are running the notebook for yourself.** Run it as normal. The restriction on saved outputs described below does not apply to this case.

**You are editing the folder in order to commit a change.** Leave the notebook's saved outputs as they are. Those outputs record a real run, which leads to two specific prohibitions:

- Do not regenerate the saved outputs.
- Do not hand-edit the saved outputs so that they match later source changes.

The dividing line between the last two cases is the commit. A personal run of `distill_documents_into_knowledge_wiki.ipynb` proceeds in the ordinary way, whereas a change headed for a commit keeps the recorded outputs untouched.